An events manager is looking at a thin sign-up list for a regional gathering and has little time to find the right invitees and rally the sales team.

Cyera's marketing team, which runs more than 1,000 events a year ranging from CISO dinners to DataSecAI gatherings with hundreds of executives, used Claude Cowork ahead of a New York event. According to Anthropic's case study, the team had Cowork query Salesforce for every tri-state opportunity and contact, build a 3,500-person list matching the target demographic, and reach out to every salesperson and their manager. The case study reports that registrations went from 105 to more than 400 overnight. Salesforce was one of 40 tools Cyera had connected to Cowork.